**Q: Is Claude Platform on AWS stuck with base64-only PDFs the way Bedrock is? They're both Amazon, so I assumed yes.**

That assumption doesn't hold. Claude Platform on AWS is grouped with the first-party Claude API and Claude Models on Google Cloud (Anthropic managed). All three offer PDF support for all models, in both the Messages API and Managed Agents, and none of them has a base64-only restriction listed.

The "base64 sources only" note, meaning that the PDF has to be encoded and placed in the request itself, is attached to other offerings: Amazon Bedrock, Amazon Bedrock (bedrock-runtime) and Claude Models on Google Cloud (Google managed). The cloud vendor's name alone therefore doesn't tell you the rule, and you need the exact offering. One more thing to verify is maximum request size, which is 128 MB on the first-party Claude API and varies by platform.